The Claude mobile app, available for iOS and Android, is the mobile platform for Claude Code. It lets you start tasks and monitor them while you are away from your computer. From the app you can use cloud sessions, and you can reach local sessions on your own machine through Remote Control, the feature for driving a session from another device.